**Decision guide: plain text or Base64 in an MCP parameter header?**

Model Context Protocol (MCP) clients using Streamable HTTP face this choice for every tool argument they mirror into a `Mcp-Param-{Name}` header. SEP-2243 (created 2026-02-04, Final) makes the encoding step mandatory, with two goals: safe transmission and protection against injection attacks. Requirements adopted after finalization appear in the current specification.

**What may a header value hold?** RFC 9110 permits visible ASCII (0x21-0x7E), space (0x20) and horizontal tab (0x09). It rules out carriage return (`\r`, 0x0D), line feed (`\n`, 0x0A), null (`\0`, 0x00) and everything outside ASCII (> 0x7F).

**Is the value ordinary ASCII, like a region name?** Send it as it stands. `"us-west1"` becomes `Mcp-Param-Region: us-west1`.

**Does it contain characters beyond ASCII?** Encode it. `"Hello, 世界"` becomes `Mcp-Param-Greeting: =?base64?SGVsbG8sIOS4lueVjA==?=`.

**Does it contain a line break or another control character?** Encode it. `"line1\nline2"` becomes `Mcp-Param-Text: =?base64?bGluZTEKbGluZTI=?=`.

**Does it start or end with a space or tab, or look like an encoded value already?** Both cases require encoding too, even when every character is ASCII. A value looks encoded when it starts with `=?base64?` and ends with `?=`.

Whenever the answer is to encode, the format is the same. The client Base64-encodes the value's UTF-8 representation and sends `Mcp-Param-{Name}: =?base64?{Base64EncodedValue}?=`, with the case-sensitive markers in lowercase. Any server or intermediary that needs to inspect the value MUST decode it.